**"Give the model less to read": three forms**

"Give the model less to read" is the latency advice for input tokens on the Claude API, and it takes three forms. Trimming removes input the task doesn't need. Deferring holds content back until it is needed. Making access efficient lets the model reach only the relevant part of a document or table. All three edit `system` or `tools`, so the changes are made between conversations.